Letting Claude trigger code that runs on the user's device, such as your own restaurant lookup, is handled by Apple's standard tool mechanism. Claude makes the call and the Foundation Models framework runs the tool locally. With the Claude for Foundation Models Swift package (beta), such client-side tools are types conforming to `Tool`, passed in the session's `tools:` array: `LanguageModelSession(model: model, tools: [FindRestaurantsTool()])`.